A spreadsheet maintained by hand is how a photo-printing company tracks the secrets its teams use to call Claude. It's always stale. The organization admin wants a script that pulls the inventory, and a teammate suggests copying each full value into the sheet as a backup.

The inventory can be scripted. Organization admins who automate the management of Developer API keys, the keys that call Claude, can use Admin API endpoints on Claude Platform such as List API Keys and Retrieve API Key. The Admin API reports a disabled key's `status` as `"inactive"`, a re-enabled key's as `"active"`, and a deleted key's as `"archived"`.

The backup idea won't work. These endpoints return a partly hidden hint of a key's secret and never the secret itself. The script should also leave out the `anthropic-workspace-id` header, which Admin API requests refuse.